**Unsaved or unloaded session history in Claude Code's graphical surfaces**

If part of a session fails to save, or a resumed session comes back without its earlier messages loaded, users working in Desktop's Code tab or in VS Code are told about it. The save failure brings a warning that points to `/compact` as the way to save. The missing-history case brings a notice matching one the terminal already had. Both messages date from Claude Code version 2.1.332.